**Q: When Claude Code generates tests for my existing code, does it just hand me a file I then have to run and check myself?**

Claude Code runs the tests as part of the job. Suppose you ask it to add tests for `src/billing/invoice.ts` in the style of the tests in `tests/billing/`. It reads both the source file and that reference test directory, then generates a new test file in the existing style. Next, it runs the new file to confirm that the tests pass. If obvious coverage gaps remain after that, Claude Code flags them and asks whether you want it to address them, so you decide how much further the coverage goes.